**Q: Cell Ranger output here. I assume single-cell-rna-qc only reads AnnData, so I have to convert first?**

No conversion is needed. The single-cell-rna-qc skill in Anthropic's Bio-Research plugin (repository anthropics/knowledge-work-plugins), which runs quality control on single-cell RNA-seq data, supports two input formats. The first is `.h5ad`, the AnnData format produced by scanpy and Python workflows. The second is `.h5`, the output of 10X Genomics Cell Ranger. A file such as `raw_feature_bc_matrix.h5` can go straight into the skill's pipeline script, `scripts/qc_analysis.py`, which detects which format it was given and loads it appropriately.